**Three rounds with no movement on a feature**

After three eval rounds in which one feature of a Claude-powered app scores the same, stop writing additional material for it and ask where the failure originates. There are three candidates to examine: the grader that scores the output, the harness that executes the eval, and a structural problem. Continuing to pile on content without answering that question is the hill-climbing failure mode called grinding content at a wall.